**Q:** One of our customers has two workspaces in our product, each with its own user profile. Can both bill to the same Claude organization?

**A:** Not through two connections at once. In Claude Platform linked billing (beta), a connection ties a customer's Claude organization to one of your user profiles. Each organization can have only one connection to your app at a time, and so can each profile. A conflict returns `user_profile_already_linked`, and the start of `error_description` names the cause:

| Starts with | Meaning |
| --- | --- |
| `This organization already has an active connection` | The organization is linked through another of your profiles. |
| `This user profile already has an active connection` | The profile you sent is linked to another organization. |